Taking over a bike-repair advice app built on the Claude API, a developer finds a handover note that reads only "data terms: ask Anthropic." She wants to know what kinds of terms exist and how they relate to the features the app calls.

Anthropic has three data handling arrangements for the Claude API. They are HIPAA readiness, legacy zero data retention (Legacy ZDR), and Enterprise Frontier Safeguards (EFS ZDR), which is in beta. To see which API features an arrangement covers, she checks each feature the app uses against Anthropic's feature eligibility table.

If the company turns out to have none of the three, standard retention applies. Two policies on privacy.claude.com describe it: the commercial data retention policy (https://privacy.claude.com/en/articles/7996866-how-long-do-you-store-my-organization-s-data) and the consumer data retention policy (https://privacy.claude.com/en/articles/10023548-how-long-do-you-store-my-data).